**Sequential tool testing in the MCP Inspector**

The MCP Inspector, the browser-based testing tool in the Python SDK for the Model Context Protocol (MCP), lets a developer test multiple tools in sequence to verify complex workflows. On a document server, for instance, the developer can run the edit tool `edit_document` to modify a document and then immediately run the read tool `read_doc_contents` to confirm that the change was applied correctly.